**Chain 4 in sequence: breakdown to next report**

Chain 4 of the claude-for-manufacturing plugin, in the GitHub repository anthropics/claude-plugins-official, joins two skills through `downtime-record.md`, a handoff contract now at version 3. The order of events runs as follows.

**Before either skill is built.** The chain's build note requires the schema to be defined first. It also requires that `breakdown-diagnosis` emit the downtime record in exactly the shape that `daily-production-report` consumes, with no transformation step between them.

**After a breakdown, ahead of any diagnosis.** `breakdown-diagnosis` must surface a safety implication first. The record carries this in `safety_flagged`, a required boolean that defaults to nothing.

**At the pause for the technician.** The chain stops at a human working a physical machine, and the required `technician_step` enum records what happened there:

- `confirmed`: the technician came back and confirmed or corrected the cause.
- `pending`: the chain paused and is waiting.
- `skipped`: no technician step happened, because the run was a test or a demo, or the record was folded in straight away.

**At the handoff.** `breakdown-diagnosis` emits the record, and `daily-production-report` takes it into its downtime log and exceptions.

**In the next report.** The safety-first ordering has to survive the handoff, so the report leads with a safety-critical stoppage and does not list it as an ordinary line ranked by minutes. The value of `technician_step` explains why a diagnosis is still advice. A record folded in with the pause skipped differs from one that is waiting on a technician, and both the report and the dashboard say which it is.